**Three mistakes a skill can prevent**

In an example environment, deactivated accounts appear in query results because the `users` table uses soft deletes and needs `WHERE deleted_at IS NULL`. One user ID looks like three values, since the database calls it `user_id`, the auth service `uid`, and the billing API `accountId`. A service looks healthy because `/health` returns 200 while the web server runs, even with the database connection down, so `/ready` is the full health check. In Agent Skills, such environment-specific corrections are entries in a skill's gotchas section.